An IT administrator named Tomás is writing a script to retire an old automation identity from his organization. He plans to reuse the Admin API key already stored on his workstation.

That credential is the wrong kind for the job. The Claude API's Archive Service Account endpoint, `POST /v1/organizations/service_accounts/{service_account_id}/archive`, does not accept Admin API keys. It requires an OAuth access token that carries the `org:admin` scope.

There are two ways to get such a token. Tomás can log in from the command line:

```bash
ant auth login --scope org:admin
```

Alternatively, the token can come from a workload identity federation rule. Either way, he sends it as the bearer token in the `Authorization` header of the archive request, with the ID of the service account (the named non-human identity being retired) in the path.